During a rollout at an insurance carrier, one claims channel rejects each participation setting for Claude that the script offers, including the default one. The developer suspects a typo, yet the identical body worked on the channel before it:

```json
{"settings": {"reply_mode": {"type": "automatic"}}}
```

The body is valid. In the Claude Tag API, a beta open only to Claude Enterprise organizations, some channels can't store any reply mode, and these can include a channel stored under a Slack Enterprise Grid's ID. Every value other than `null` sent to such a channel returns `400`. Unless the request also set the channel up, that response has no `error_code`.

Such a channel keeps the mode that people choose in Slack. The script should drop `reply_mode` from its updates to that channel, and someone in the claims team should pick the mode in Slack.